**When a host switches off a developer's own hooks**

A developer's personal customization in Claude Code, including hooks set up for protection, can be ignored because of a single key that the launching app passes in parent settings. This remains possible on a fleet that deployed `parentSettingsBehavior: "merge"` together with every `allowManaged*Only` lock, since the key clears the parent-settings filter regardless and no lock stops it. That key is `strictPluginOnlyCustomization`.